**Briefing for buyers: Hebbia on the Claude Marketplace**

**What the product is.** Hebbia is a financial services AI platform that the Claude Marketplace lists as "Powered by Claude". Its tagline reads, "Make every deal and investment decision with everything your firm knows."

**Who uses it.** The users are banking, investing, and advisory teams. They rely on Hebbia for three kinds of activity: research, diligence, and building the work they deliver.

**What Claude does in it.** Hebbia's analysis is powered by Claude. By the account in Hebbia's Marketplace listing, the result is that a team can get through large volumes of documents and data both quickly and carefully, while everything remains grounded in the firm's own data, documents, and knowledge.

**What help comes with rollout.** Deployment is one of the five capabilities in the listing. Hebbia has an AI Strategy team that helps a customer firm roll out AI and manage the change, with the aim that people use it and it sticks.

**How to purchase.** Hebbia can be bought through the Claude Marketplace, where its page carries a "Request to buy" action. An organization that has an existing Anthropic commitment can apply that commitment to Hebbia. The listing invites organizations to contact the team to find the right path.